# When the Claude API refuses a customer-billed request

Linked billing, available in the Claude Platform OAuth beta, lets an app's operator decide request by request whether a linked customer or the operator pays. An organization that Anthropic has limited to billing customers doesn't have this choice and must bill the customer. A request asks for customer billing by setting `billing_policy` to `{"type": "billing_policy", "bill_to": "user_profile"}`, naming the customer's user profile, and sending the `user-profiles-billing-2026-10-01` beta header.

If the customer can't be charged, the Claude API refuses such a request. It does not shift the cost to the operator. On `/v1/messages`, the field `error.details.error_code` holds the code that explains the refusal, and three codes cover the causes described here.

The first, `user_profile_billing_not_authorized`, can be a matter of timing. After the code exchange, in which your back end redeems the customer's approval, a new connection can take roughly 10 seconds to start working. A request refused with this code during that period should be repeated after the period ends. A refusal that persists beyond it needs further investigation.

The second, `user_profile_not_billable`, can point to the customer's organization. It can mean that the organization can't be billed, for instance because no billing has been set up for it.

The third, `linked_organization_spend_limit_reached`, is about available funds and limits. It appears when spending through your app reaches the cap that applies to that customer, and also when the customer's organization reaches its own monthly spend limit. An account with no credit that can pay for the request produces the same code, so the code alone doesn't distinguish among the three.